**Q: Users of my iPad app often leave a conversation and come back later. Can I make Claude's prompt cache last longer, or mark which part of the prompt gets cached?**

Neither is adjustable through Claude for Foundation Models, the beta Swift package for using Claude inside Apple's Foundation Models framework. The two settings you're describing are the cache TTL (how long cached content lives) and breakpoint placement (where the cached portion of a prompt is marked). Both are prompt caching controls, and Apple's provider protocol has no way to express them, so the package doesn't expose them. Caching itself still happens: the package applies it automatically, with no setup from you. You simply can't tune it. The package isn't a general-purpose Messages API client; direct Messages API access in another language comes from Anthropic's Client SDKs.